**Troubleshooting: a segment of the Claude Code status line is blank**

**Symptom.** A status line script, the shell command that Claude Code feeds session JSON on stdin, shows nothing useful for one field while the others work.

**Likely cause.** The field isn't in the JSON, because the condition that produces it hasn't been met. Find your field below.

*`session_name` is missing although the session displays a name like `my-app-3f`.* That is the default display name, and it doesn't fill this field. The field shows up when you have set a custom name with `--name` or `/rename`, or once an AI-generated session title exists. Run `/rename` to set one.

*`prompt_id` is missing at startup.* This UUID identifies the user prompt being processed, so it first appears after the first user input.

*`effort` is missing.* It is included only when the current model supports the reasoning effort parameter.

*`vim` is missing.* Vim mode has to be enabled for this object to be sent.

*`agent` is missing.* Claude Code adds it only when it runs with the `--agent` flag or has agent settings configured.

*`rate_limits` is missing.* Two conditions must both hold. First, you must be a claude.ai Pro, Max or Ultra subscriber, or be behind a Claude apps gateway that sets a spend limit for you. Second, the session must have had its first API response. An eligible user who has just opened a session won't see the object yet.

**Fix.** Have the script print each of these segments only when its field is present.